A cloud engineer deploys her stack without errors, but the agent's container dies with no explanation. She has no message to search for and needs a lead.

The CLAUDE.md of Anthropic's archived riv2025-long-horizon-coding-agent-demo describes this under issues #20-21 as an IAM role mismatch. CDK, the tool that deploys the infrastructure, attached its policies to `AmazonBedrockAgentCoreSDKRuntime-*` instead of `claude-code-agentcore-role`, the role that the container runs as. The container silently crashed. The project fixed it by adding `AGENTCORE_ROLE_NAME` and `VPC_ID` as Makefile defaults for the `deploy-infra` target, so this command passes the correct values:

```bash
make deploy-infra
```

If she has adapted the demo, she should check that the role receiving the policies is the container's execution role.